A developer joins a company that makes translation software and proposes trying Claude Fable 5.2. A colleague mentions that the organization has an older agreement with Anthropic under which no request data is retained, and asks whether the new model works under it.

That agreement is a legacy zero data retention arrangement, or Legacy ZDR. Claude Fable 5.2 and Claude Mythos 5.2 aren't available under Legacy ZDR unless Anthropic expressly authorizes it. Both models require 30-day data retention, and on the Claude API a request from an organization or workspace without it fails.

The company has two paths. It can contact its Anthropic account team about the arrangement, or it can configure retention for individual workspaces. With the second, the developer's translation trial would send its `claude-fable-5-2` requests from a workspace set to 30-day retention.